An editor in a medical communications team is checking a draft competitor report and finds a drug described in three short lines starting "Efficacy:", "Safety:" and "Limitations:". She wonders whether that layout is acceptable. Under the asset-comps skill in Anthropic's GitHub repository anthropics/life-sciences, it isn't. The skill's synthesis phase, which produces a competitive map of rival drugs, tells Claude not to split one drug's description into labelled parts, whether as bullets or as one-line paragraphs. Points that belong together are written as sentences that say how they connect.

Bullets are allowed in three places only: the "Other programs" lists, Gaps and Sources. Each bullet runs one or two sentences and is never nested under another. If the editor sees a bulleted list in the bottom line or the competitive dynamics discussion, the draft departs from the format and should be rewritten as prose.